**Is there a cheat sheet for decoding Claude Tag's Activity Feed event names? None of them say "channel" or "Bundle".**

Every Claude Tag event name starts with `ccr_agent_`, and the names use their own vocabulary:

| Word in the event name | Meaning in Claude Tag |
| --- | --- |
| agent | A Slack channel or Slack workspace |
| proxy profile | A Bundle |
| proxy rule | A domain entry, or the hosts and paths that get a Bundle credential |

Read that way, `ccr_agent_deleted` means a channel or workspace was removed, `ccr_agent_proxy_profile_unbound` means a Bundle was detached, and `ccr_agent_proxy_rule_deleted` means a domain entry or a credential was deleted. These names apply to changes from claude.ai as well as from the Claude Tag API, which is a beta for Claude Enterprise organizations.